Home brewers log batches in a hobby app that asks Claude to "write up the tasting notes nicely." The cards on screen need four labeled lines, yet the prompt never mentions them, and the layout differs from batch to batch.

The prompting technique that fits is to define the output format precisely. The definition can be written as JSON, as XML or as a custom template, and its purpose is to have Claude follow every output formatting element that the developer requires. Since the cards are plain text, a custom template serves well:

```text
Structure the tasting notes like this:

Style: Beer Style
Aroma: One sentence.
Flavor: One sentence.
Next time: One suggestion.
```

An XML version would use tags for the same four fields. Should the app come to need JSON that follows a schema, structured outputs is the better tool, unless more flexibility is needed than a schema allows.